# Decision Guide: Which Anthropic Java SDK Version Covers an Organization Task

Several organization-level features reached the Anthropic Java SDK in separate December 2026 releases. The table gives the release that added each one.

| Task | Added in | Date |
|---|---|---|
| List, read or update Admin API keys | 3.22.0 | 2026-12-14 |
| Filter the API key list by type and principal, or use `key_type` | 3.22.0 | 2026-12-14 |
| Use chat and session tags in the usage and cost reports | 3.22.0 | 2026-12-14 |
| Set `allow_on_chats_and_sessions` on Project tag keys | 3.22.0 | 2026-12-14 |
| Filter the usage and cost reports by Claude Meetings | 3.22.0 | 2026-12-14 |
| Filter the usage and cost reports by Claude Science | 3.25.0 | 2026-12-18 |
| Set Workspace `safeguards_storage` to `none` | 3.25.0 | 2026-12-18 |
| Work with Academy enrollments | 3.26.0 | 2026-12-21 |

**Combining tasks.** The newest row among the needed tasks sets the minimum version. A report filtered on both Claude Meetings and Claude Science needs 3.25.0 or later, even though Claude Meetings entered the product filter in 3.22.0. A tool that also handles Academy enrollments needs 3.26.0 or later.

**The `none` value.** Version 3.25.0 added `none` as a value of the Workspace `safeguards_storage` setting, and it is the value for zero data retention.

**The exception that runs backward.** Deleting Admin API keys is missing from the table on purpose. Version 3.22.0 added deletion along with reading and updating, but version 3.26.0 removed the endpoint that deletes Admin API keys. A newer SDK version is therefore no route to that operation.